**How to launch and connect the MCP Inspector for a Python server**

The MCP Inspector is the browser-based debugger for Model Context Protocol (MCP) servers that comes with the Python MCP SDK. These steps take you from a terminal to a connected server.

**Before you begin.** Have Node.js 22.19 or later installed. The `mcp dev` command now launches version 2 of the inspector, and that version depends on it.

**Step 1: Activate the Python environment.** The exact command depends on the project, so look it up in the project's README.

**Step 2: Start the inspector.** Pass the name of your server file to `mcp dev`. For a file called `mcp_server.py`:

```bash
mcp dev mcp_server.py
```

**Step 3: Open the URL.** A development server starts and gives you a local address, which is usually on port 6277. Load it in your browser.

**Step 4: Connect.** Find your server's card and turn on its switch. This replaces the "Connect" button of version 1, which appeared on the left side of the opening screen and, when clicked, started the server and loaded its tools.

**Step 5: Go to the tools.** As described for version 1, a connected inspector has a navigation bar with sections like Resources, Prompts and Tools. Open Tools to see what your server makes available and to begin testing each tool.